**Q: If one `claude-agent-sdk` wheel is too big for PyPI, the whole release fails, doesn't it?**

No, a single oversized wheel does not block a release of the Claude Agent SDK for Python. PyPI rejects any file over the project's per-file limit of 250 MiB, which was raised from the default 100 MiB in pypi/support#12263. When a wheel exceeds that size, the publish job leaves it out, shows a warning on the run, and publishes the sdist (the source distribution) along with the other wheels. The omitted wheel stays in the run's build artifacts. A release still fails in two cases: when the sdist is over the limit, or when every wheel is over it.